`OfBetaManagedAgentsAgent` is the typed variant of `anthropic.BetaSessionNewParamsAgentUnion` that ties a Claude Managed Agents session to one specific agent version in the Go SDK. It points to an `anthropic.BetaManagedAgentsAgentParams` with the agent's `ID` and a `Version` wrapped in `anthropic.Int`. Go SDK 2.16.0 and earlier call this field `OfBetaManagedAgentsAgents`. The value fills `Agent` in `client.Beta.Sessions.New`.

```go
Agent: anthropic.BetaSessionNewParamsAgentUnion{
    OfBetaManagedAgentsAgent: &anthropic.BetaManagedAgentsAgentParams{
        ID:      agent.ID,
        Version: anthropic.Int(agent.Version),
    },
},
```